Watching particular files on disk from Claude Code means naming them in the `matcher` field of a hook, a user-defined handler that runs automatically, registered on the `FileChanged` event; it fires when one of those watched files changes. For changes to a configuration file while a session is underway, Claude Code offers a separate event named `ConfigChange`.